A person's recorded statement, known as an attestation, can displace the software comparison of current value and recommended value in claude.ai Security posture for as long as the statement is in effect. The override has a limit in the Compliance API response, where an attestation of Completed paired with a failing check still comes back as `failed`. Controls that behave this way, such as `sso_enabled`, are the automatic controls.